`activeForm` is a task's active label, the text that a todo progress display shows while the task is in progress. A tracker written with the Python Agent SDK reads it from the input of both `TaskCreate` and `TaskUpdate` tool calls, and it accepts the snake_case spelling `active_form` as a fallback. On an update, the stored label is replaced only when either key holds a value. Both tools require a session that has the task-tracking tools.

```python
active = block.input.get("activeForm") or block.input.get("active_form")
if active:
    task["activeForm"] = active
```